**Q: We run everything through Amazon Bedrock and write our services in TypeScript. My team wants to try Claude Managed Agents. Which release of Anthropic's Bedrock package brought that in?**

Look for version 1.2.0. That release of Anthropic's TypeScript Bedrock SDK (`@anthropic-ai/bedrock-sdk`), dated 2026-12-01, added support for Claude Managed Agents on Amazon Bedrock. A project still pinned to 1.1.0 (2026-10-22) or anything before it is on a release that came out ahead of this addition, so updating `@anthropic-ai/bedrock-sdk` to at least 1.2.0 is the step to plan for before your team starts using Managed Agents on Bedrock.